# Design note: workspace-level and channel-level settings in Claude Tag

A tool that manages Claude in Slack through the Claude Tag API (beta, for organizations on a Claude Enterprise plan) has to decide where each setting lives. This note explains the choice.

**One base URL.** Configure `https://api.anthropic.com/v1/organizations/claude_tag` once and append either `/slack_workspaces` or `/slack_channels`; paths for both resources begin with it.

**Shared values go on the workspace.** Discover workspaces with `GET /slack_workspaces`, inspect one with `GET /slack_workspaces/{id}`, and update it with `POST /slack_workspaces/{id}`. Channels inherit what the workspace holds, so a common `model` or common `instructions` can be written once. To return a channel's setting to the inherited value, send `null` for it.

**`reply_mode` stays on channels.** This setting controls when Claude replies, and it is the single channel setting that a workspace doesn't accept. The tool must send it per channel. It also can't be cleared with `null`; send `{"type": "automatic"}` instead.

**Inheritance shapes how Claude is excluded.** Suppose a workspace has `enabled` set to `true` and one channel must go without Claude. Removing that channel would put it back under the workspace's settings, which can turn Claude on there again, and removal can't be undone. The tool should keep the channel and set its own `enabled` to `false`. A channel shared across Enterprise Grid workspaces is an exception that calls for other controls.

**Verify the result.** Read the channel with `include_inherited=true`. In the response, `settings` shows the values in effect and `sources` shows where each comes from.